**The MCP 2026-07-28 release and its effect on transports**

The 2026-07-28 release of the Model Context Protocol (MCP) made a remote MCP server a normal HTTP workload. MCP increasingly relies on HTTP specifics such as headers and status codes to carry transport-level information. The roadmap updated 2026-11-16 names three consequences. Every HTTP-native feature needs a second design for stdio, the stdin/stdout transport of local servers, or it doesn't work locally. SDKs maintain two transport pipelines. Protocol metadata is duplicated across HTTP headers and message fields, which servers have to cross-validate.